Once a replacement credential is deployed on your Claude Enterprise MCP tunnel, retiring the old one is a job for an Owner or Primary Owner. That person goes to https://claude.ai/admin-settings/tunnels, which is **Organization settings > Tunnels** in claude.ai, and opens the tunnel's page. Every certificate authority (CA) and connect token there has a three-dot menu, and the item to choose in it is **Revoke**.